**Q: What's the Claude Compliance API endpoint for reading a remote session's transcript?**

A: Use "Retrieve remote session messages", a GET request on this path:

```
GET /v1/compliance/apps/sessions/remote/{claude_remote_session_id}/messages
```

Replace `{claude_remote_session_id}` with the identifier of the remote session you want to read. The call is scoped to that one session, so the transcript that comes back covers only the session named in the path. It holds the session's user prompts, the assistant's responses, and the tool calls along with their results. Each entry in the transcript is described by the `MessageListResponse` object.